# From startup to shutdown: when each HTTP decision is made in the Anthropic Python SDK

A Python process that uses the Anthropic Python SDK settles its HTTP behavior at three moments, and a step taken at the wrong moment can have no effect.

**Before the imports.** The SDK sends requests with `httpx2`, an API-compatible fork of `httpx`. Tracing and mocking tools that patch `httpx` observe those requests only if `httpx2.alias_httpx()` has run. The function redirects `import httpx` to `httpx2` for the whole process, and it belongs at startup, called once, while nothing has yet imported `httpx`.

Test runs move this moment earlier than many developers expect. The plugins for `respx` and `pytest-httpx` import `httpx` before `conftest.py` executes, so an alias placed there arrives late. The call goes into a separate module, and `python -m pytest -p <module>` loads that module first.

**At construction.** The destination server is chosen with the `base_url` argument of `Anthropic`, or with the `ANTHROPIC_BASE_URL` environment variable when the address should stay out of the code.

**At the end.** Connections close in one of three ways. Garbage collection of the client closes them by default, `.close()` closes the client on demand, and a `with` block closes it on exit.

The program below passes through all three moments in order:

```python
import httpx2

httpx2.alias_httpx()

from anthropic import Anthropic

with Anthropic(base_url="http://my.test.server.example.com:8083") as client:
    message = client.messages.create(
        model="claude-opus-5-6",
        max_tokens=1024,
        messages=[{"role": "user", "content": "Hello, Claude"}],
    )

# The HTTP client is closed at this point
```